**One list of approved models for chat and agentic work**

An IT administrator at an engineering firm has restricted which Claude models employees can pick. Staff will soon start a question as a chat and let Claude carry on by running code and editing files, and he is searching the settings for a second list to cover that longer work.

He doesn't need one. On Enterprise plans, the new unified Claude experience (called Chat and Cowork unified in admin settings) begins every conversation as a chat and moves into a Cowork cloud session when a task needs agentic work. The model allowlist, the set of permitted models that an admin defines, applies to both chat and agentic work in this experience. The list he already set therefore governs the quick question and also the spreadsheet task that follows it in the cloud sandbox.